**Authenticating a call to the Sentry REST API**

To call Sentry's REST API, a request needs the base path `${SENTRY_URL}/api/0/` and the token in an authorization header:

```
Authorization: Bearer ${SENTRY_TOKEN}
```

When the request has a body, a second header, `Content-Type: application/json`, goes with it. These rules open the file `sentry/skills/sentry-api/references/api.md`, which also lists `https://docs.sentry.io/api/` as Sentry's official docs. That file is the endpoint reference of the `sentry-api` skill, shipped in the `sentry` plugin of Anthropic's claude-tag-plugins repository on GitHub.